`BetaMessageBatch` is the object returned by the Claude API's beta Create a Message Batch endpoint, `POST /v1/messages/batches`. It describes a batch of Messages requests through ten fields. `type` is always `"message_batch"` and `id` identifies the batch. The timestamps are `archived_at`, `cancel_initiated_at`, `created_at`, `ended_at` and `expires_at`. Progress appears in `processing_status` and `request_counts`, and `results_url` links to the results file once processing ends.